Listing a Claude Managed Agents session's output files and downloading one of them use different headers. The listing call sends `anthropic-beta: managed-agents-2026-04-01`, while the download leaves it off and sends just the API key and the version header. To copy an agent's summary to your machine, give cURL a destination with `-o` and request `GET /v1/files/$FILE_ID/content`.

```bash
curl "https://api.anthropic.com/v1/files/$FILE_ID/content" \
  -H "x-api-key: $ANTHROPIC_API_KEY" \
  -H "anthropic-version: 2026-10-21" \
  -o summary.txt
```